**Sensitive data handling in MCP Sampling**

Sensitive data handling is a mandatory requirement of Sampling, the Model Context Protocol (MCP) feature that lets servers request model completions via clients. Both the client and the server MUST handle sensitive data appropriately. The other four general security considerations are weaker: user approval controls, message content validation, respect for model preference hints and rate limiting are all SHOULD-level. The requirement is stated in protocol version `2026-07-28`, in which Sampling is deprecated.